When a hosted agent calls a tool, that tool needs somewhere to execute. Anthropic supplies the place by provisioning a sandboxed container every time a session (one run of the agent) is set up, and tool execution happens inside it. This container-per-session arrangement is how Claude Managed Agents works unless the developer chooses a `self_hosted` environment and provides a worker of their own.